**When the Publish button is missing for an approved connector**

A developer whose remote MCP server or MCP App has been approved for Claude's Connectors Directory may find no **Publish** button on the connector's page at claude.ai/directory/manage. The fix is to ask someone else to publish it. Two kinds of people can take the request: an Owner of the organization, or anyone with the **Directory** permission. Separately, a listing submitted with **Multiple URLs** or **URL pattern**, the options under **Users connect to different URLs**, isn't publishable until it has the **Verified** label.